**Q: If I turn on `allowedPluginMcpServers` in Claude Desktop on 3P, do I have to add our own managed servers and internal plugins to that list so Code sessions keep them?**

You don't. `allowedPluginMcpServers` is a URL allowlist for MCP servers bundled in marketplace plugins and in plugins users install themselves. Your managed servers (from `managedMcpServers`) and the servers from the organization plugins directory still load in Code sessions when it's set.

One combination changes that: if `isLocalDevMcpEnabled` is also `false`, the `.mcpb` and `.dxt` files in the organization plugins directory don't start. Also expect servers that users define themselves, in `~/.claude.json`, in a project's `.mcp.json`, or with `claude mcp add`, to stop loading once the allowlist is set.